The **Compliance API** switch, found at **Organization settings > API**, doesn't affect only the organization in which it is turned on. It starts Compliance API recording in every organization under the same parent organization. A Primary Owner who wants the switch on to audit a Claude Desktop deployment through the Compliance API's Activity Feed should therefore first check what the Compliance API captures in the company's other organizations under that parent.